**The Security posture page shows a control as Passed, but the Compliance API rates it `failed`. Is the API wrong?**

Both can be behaving as designed. This mismatch occurs when an automatic control's check fails while a Completed attestation is in effect. The page displays Passed. The API response returns status `failed` and rating `failed`, and it uses `failed` even where the check alone would have produced `review`.

The response offers no direct sign of the cause, because a Completed attestation on an automatic control is never shown and `attestation` is `null`. When the check passes, a Completed attestation changes nothing: the control keeps the status that the check gives (`passed`, `matches_profile` or `exceeds_baseline`), it is rated `passed`, and the attestation remains hidden.